# Worked example: a Claude Desktop pilot on virtual desktops behind a proxy

An administrator pilots Claude Desktop's Code tab on non-persistent Windows virtual desktops. The organization has IP allowlisting enabled for Claude, and its network team prefers few firewall wildcards.

She starts with the narrower Anthropic host list. The named hosts are `anthropic.com`, `api.anthropic.com`, `s-cdn.anthropic.com`, `assets-proxy.anthropic.com`, `claude.ai`, `a.claude.ai`, `assets.claude.ai`, `downloads.claude.ai`, `claude.com`, `platform.claude.com`, and `sso.claude.com`. Four entries stay as wildcards because certain subdomains are dynamically generated: `*.livepreview.claude.ai`, `*.livepreview.claude.app`, `*.claudeusercontent.com`, and `*.claudemcpcontent.com`. She adds the third-party browser-check hosts, `hcaptcha.com`, `*.hcaptcha.com`, and `challenges.cloudflare.com`, on top.

Next she finds that the proxy sends `bridge.claudeusercontent.com` out through a range that its vendor shares among customers. Putting that range on the IP allowlist would admit the vendor's other customers too, and adding the egress address is acceptable only when it is dedicated to her organization. She reroutes the host through the egress that already carries `claude.ai` and `api.anthropic.com`.

For the image, she runs the provisioning command with administrator rights, which adds the MSIX package to the base image. She skips the second deployment task, persisting each user's Windows profile.

The following morning every pilot user has to sign in to their Claude account again. Their lists of local and SSH sessions are empty, their own SSH connections must be re-added, and one developer's Desktop can't rejoin a task still running on a remote machine. All of this comes from losing Desktop's folders under `%LOCALAPPDATA%` (`Claude-Data`, `Claude-3p`, and `Packages\Claude_pzs8sxrjxfjjc`) at each Windows sign-in, so she sets up profile persistence that includes all three.